# Which Claude Tag switch should you turn off?

Claude Tag admin settings have several switches that stop Claude in Slack, and each covers a different area. Start from what you want to stop.

**Everything, direct messages included.** Use **Enable Claude Tag in Slack**, at the top of `claude.ai/admin-settings/claude-tag`. With it off, Claude is off in every channel and in direct messages.

**Channels by default, keeping exceptions.** Use **Respond in all channels**, at the top of the **General** tab on the **Slack** page. It is the default for every workspace and channel. A channel keeps Claude if its own enable switch or its workspace's enable switch is on. Members with a connected Claude account keep their direct messages. The Enterprise plan shows this switch, as do Team organizations whose configuration can't be expressed as one on-or-off choice.

**All channels on the Team plan.** Use **Respond in channels**, at the top of the **General** tab at **Claude's access > Channels > Slack**. One switch covers the channels of every connected workspace. Turning it on doesn't override a workspace that was turned off on its own.

**One workspace.** Where per-workspace controls are available, turn off **Enable Claude Tag in this workspace** on the **General** tab of the workspace's page. Claude goes quiet in its channels, apart from a channel whose own enable switch is on.

**One channel.** Where per-channel controls are available, turn off **Enable Claude Tag in this channel** on the **General** tab of the channel's page. Claude is then off in that channel.